For a podcast production app, an agent drafts show notes and saves them under `/mnt/session/outputs/` in its session. The app can already see the file in a listing. What remains is getting a copy onto the app's own disk.

Saving a Claude Managed Agents output file with the Python SDK takes two calls. `client.beta.files.download(f.id)` fetches the content by file ID, and `write_to_file` on the returned object writes it to a local path:

```python
import os

out_dir = os.path.join("session_files", session.id)
os.makedirs(out_dir, exist_ok=True)

files = client.beta.files.list(
    scope_id=session.id,
    betas=["managed-agents-2026-04-01"],
)
for f in files.data:
    if not f.downloadable:
        continue
    file_content = client.beta.files.download(f.id)
    out_path = os.path.join(out_dir, f.id)
    file_content.write_to_file(out_path)
```

The local path is built from `f.id` because `f.filename` is untrusted.